**Role-based system prompts for Claude**

A role-based system prompt tells Claude to act like a particular type of professional instead of handing it a list of do's and don'ts. Claude then answers as that person naturally would. For chatbots built with Claude on Amazon Bedrock, this brings several benefits. Claude gets guidance on responding consistently, it takes on the mindset and constraints of the role, and its responses stay focused and on-brand automatically. The developer also doesn't need to anticipate every possible scenario.